If one person starts work with Claude in a Slack thread and a colleague from the same channel replies there later, the colleague continues that same work instead of starting something new. Claude Tag ties every thread to a single persistent unit of work that any channel member can pick up with a reply in the thread. That unit, which stands behind one conversation, is a session.